A general counsel wants to be sure she hears about the serious launch issues without being pulled into every new question. The Escalation table in the practice profile template of Anthropic's product-legal plugin (claude-for-legal repository) sets out three routes, with columns for the trigger, who it escalates to and by what method.

A pattern from the "usually blocks" table, the list of issues that have stopped launches at this company, goes to the general counsel (GC). A novel issue that isn't in the risk calibration table goes first to the product counsel, and then to the GC if it remains unclear. A regulatory inquiry tied to a launch goes to the GC immediately.

The escalation matrix is among the settings people tune most often, and it can be edited directly in `~/.claude/plugins/config/claude-for-legal/product-legal/CLAUDE.md`.